Claude Duet for Mac is a desktop app that opens Claude Duet in a window of its own. Signing in brings up the same account, chats, and tasks that a person already has in Claude Duet on their phone and on the web. The app is offered on Pro, Max, Ultra, and Team plans. Enterprise plans have it only as part of the private beta.